Stuck sessions on a Claude Code self-hosted runner have no wall-clock lifetime limit by default, since the setting for it starts at `0`, meaning disabled. To add that safety limit, pass a number of minutes to `--kill-session-after-min`, or a number of milliseconds to `SELF_HOSTED_RUNNER_MAX_LIFETIME_MS`. Runners before v2.1.260 terminated the session at that point, while later ones try a release first. Self-hosted environments run Claude Code cloud sessions on your own hosts and are a public beta for Team and Enterprise plans.

```bash
# Eight hours
export SELF_HOSTED_RUNNER_MAX_LIFETIME_MS=28800000
```